A user who wants to know what became of each uploaded document can check the setup summary, where every file has a single line covering its identified type, the step it fed and the information it supplied; unidentified files appear marked as such. Uploading does not itself change anything, because action on file contents waits for the yes at Step 11, after which the profile is written one time. The Claude for Manufacturing plugin sets out both rules in the document intake step of its `onboarding` skill.